**`--system` and `--content`: `ant` flags that don't read files**

`--system` on `beta:agents` and `--content` on `beta:memory-stores:memories` are plain scalar flags of Anthropic's `ant` CLI that pass an `@path` value to the Claude API exactly as written. They are examples of a wider rule: `@path`, the notation for inlining a file, is not reliable on plain scalar flags. A field of this kind can be loaded from disk by setting it in a stdin body, which `ant` merges with the flags:

```sh
ant beta:agents create --name "Researcher" --model '{id: claude-sonnet-5-6}' <<'YAML'
system: "@./prompts/researcher.txt"
YAML
```